**Can we add Enterprise Frontier Safeguards to our existing organization? We hold a BAA with Anthropic plus Legacy ZDR, and I'd hoped a word to our account team would do it.**

With that combination, use Enterprise Frontier Safeguards (EFS) in a new organization. This applies to any company that has both a Business Associate Agreement (BAA) with Anthropic and Legacy Zero Data Retention (ZDR).

Don't confirm that your current organization is free of protected health information (PHI). That holds for both channels, the Verification Portal and your account team, so a conversation with the account team is not an alternative route. EFS, which is in beta, is not a HIPAA-eligible service and isn't covered under your BAA, so PHI must stay out of any workspace that uses it.